A catering app's menu agent should build the banquet plan itself but get a second opinion from another model before finalizing. Its developer is looking for a way to put a model name into the agent's list of helpers.

The list is the wrong place. In Claude Managed Agents (beta), `predefined_agents` lists hold agents, while an advisor, a model consulted mid-turn for guidance such as planning or review, is its own setting in the `multiagent` block:

```json
{
  "multiagent": {
    "type": "multiagent_20261001",
    "advisor": { "type": "enabled", "model": "<model id>" }
  }
}
```

The advisor serves the session's primary thread, where the menu agent reports its activity, and the menu agent keeps doing the work after each consultation. No other thread can consult it. Consultations are billed at the advisor model's rates. Neither advisor models nor the `multiagent_20261001` type are available on Amazon Bedrock.